A ride-sharing company's support assistant uses Claude Models on Google Cloud (Anthropic managed). Its reliability engineer wants traces in the company's monitoring tool and a panel showing throughput ceilings and spend.

These Admin API endpoints are callable there, at the organization-level base URL with the platform's credentials:

- **Telemetry destinations API**, to send OpenTelemetry traces to an observability platform.
- **Rate Limits reads:** `GET /v1/organizations/rate_limits` and `GET /v1/organizations/workspaces/{workspace_id}/rate_limits`.
- **Usage and Cost Analytics API** (beta): `/v1/organizations/analytics/usage` and `/v1/organizations/analytics/cost`.
- **Legacy Usage and Cost API**, usage endpoint: `/v1/organizations/usage_report/messages`.
- **Workspaces:** create, get, list, update and archive on `/v1/organizations/workspaces`.
- **External keys** for customer-managed encryption keys (CMEK): create, get, list, update and delete on `/v1/organizations/external_keys`.

The first three cover the traces and the panel.